**Update Workspace with curl on the Claude API**

Update Workspace (`POST /v1/organizations/workspaces/{workspace_id}`, beta) changes a Workspace's settings. This curl command sets the color shown in the Anthropic Console, the name and the tags:

```bash
curl https://api.anthropic.com/v1/organizations/workspaces/$WORKSPACE_ID \
    -H 'Content-Type: application/json' \
    -H 'anthropic-version: 2026-10-21' \
    -H "Authorization: Bearer $ANTHROPIC_API_KEY" \
    -d '{
          "display_color": "#6C5BB9",
          "name": "Workspace Name",
          "tags": {"env": "prod", "team": "platform"}
        }'
```

The body can also include `external_key_id`, an `ekey_` ID for a customer-managed encryption key configuration, and `user_profile_id`, a `uprof_` ID. Add these with care, because neither can be replaced or removed once it is set.